**How to set a Claude Office add-in attribute for one user**

These steps follow the `update-user-attrs` command of the `claude-for-msft-365-install` plugin. They write an extension attribute, a per-user config value on an Entra user, through Microsoft Graph. In the commands, `<upn>` is the user's UPN (for example `alice@acme.com`) and `<key>` is a supported attribute name such as `gcp_region`.

**1. Write the value.**

```bash
az rest --method PATCH \
  --uri "https://graph.microsoft.com/v1.0/users/<upn>" \
  --body '{"extension_c2995f3111e74882b7a7ef9def0a0266_<key>":"<value>"}'
```

This is the normal route for non-secret keys such as regions and project IDs. A secret (`gateway_token` or `google_client_secret`) entered this way ends up in shell history and in the conversation transcript. If that is a problem, use the command's bulk CSV route instead.

**2. Expect no output.** A successful PATCH returns 204 with an empty body.

**3. Read it back.** Graph reads are immediately consistent with the write, so the check can run straight away.

```bash
az rest --method GET --uri "https://graph.microsoft.com/v1.0/users/<upn>?\$select=extension_c2995f3111e74882b7a7ef9def0a0266_<key>"
```

**4. List everything, if needed.** When the exact key names aren't known, query the `/beta/` endpoint and keep only the keys that begin with "extension".

```bash
az rest --method GET --uri "https://graph.microsoft.com/beta/users/<upn>" | jq 'to_entries | map(select(.key | startswith("extension"))) | from_entries'
```

**5. Interpret errors.** A 404 means the UPN is wrong. A 403 means the `az login` session lacks the `User.ReadWrite.All` permission, and the admin needs to re-consent or use an admin account.